**Worked example: a product-by-product report for August 2026**

An analyst wants to show how an organization's members used Claude products during August 2026, working from the Claude platform's organization Analytics API.

She begins with artifacts. Each `AnalyticsArtifactActivity` object gives her the artifact-creation activity for one (`artifact_type`, `is_shared`) bucket on a given day. To see the rows by product, she adds a grouping:

```
group_by[]=product
```

The rows are now split further by the flat group key, and the counts in each row are scoped to that cut. Her other choices under `AnalyticsArtifactGroupBy` were `rbac_group_id` and `user_id`.

Next she checks the dates. For 2026-08-01 through 2026-08-16, the data contains claude.ai chat artifacts only, because counting of Claude Code and Cowork artifacts begins on 2026-08-17. From that day onward she looks for them under the `text/html` type. Her report notes that the absence of Claude Code and Cowork artifacts before 2026-08-17 is not evidence that nobody created any.

Finally she lists the objects that give activity metrics for a single user on a given day:

- `AnalyticsChatMetrics` reports Claude.ai activity.
- `AnalyticsClaudeCodeMetrics` reports Claude Code activity.
- `AnalyticsCoreCodeMetrics` reports core Claude Code activity.
- `AnalyticsCoworkMetrics` reports Cowork activity.
- `AnalyticsDesignMetrics` reports Claude Design activity.